**A user saw half a paragraph presented as the finished answer. How?**

*Our Python app displays Claude API text as it streams. I assumed a response either arrives whole or not at all.*

That assumption doesn't hold for streams. If a stream is interrupted, your application may be left with incomplete content, so the consuming code has to handle partial responses. One approach is to label the output as incomplete when the connection is lost:

```python
try:
    with client.messages.stream(
        model="claude-opus-5-6",
        max_tokens=64000,
        messages=[{"role": "user", "content": "Describe our return policy"}]
    ) as stream:
        for text in stream.text_stream:
            print(text, end="", flush=True)
except anthropic.APIConnectionError:
    print("\n[Reply incomplete. Please retry.]")
```

In the event stream, `message_stop` is the signal that the message is complete.